Trying out a localization agent for game subtitles, a developer sends a single request, sees no reuse reported, and starts hunting for a misplaced setting.

That result is expected for the first request with prompt caching on the Claude Messages API. The agent calls `claude-opus-5-6` with four `cache_control` breakpoints: on the last tool definition, on the style instructions, on the RAG documents (retrieved glossary pages) and on the final user message. Nothing has been cached yet, so the request has no cache hits. Its usage shows:

- `cache_read_input_tokens`: 0.
- `cache_creation_input_tokens`: the tokens of tools, instructions, RAG documents and conversation history together.
- `input_tokens`: near 0, as it counts the tokens after the final breakpoint.

Reuse shows up on a follow-up request within the cache lifetime, 5 minutes by default, that appends a turn and leaves earlier content unchanged.